The default HTTP client in Anthropic's PHP SDK setup is a buffered PSR-18 client, and it never returns when used on the event stream of a Claude Managed Agents session, which is open-ended. For that reason, calls to `$client->beta->sessions->events->streamStream()` need a streaming Guzzle transporter, meaning a Guzzle client created with `['stream' => true]`. The requirement is limited to `streamStream()`; other calls, `events->send()` among them, keep the default client.